**Q: Did Law&Company just go with Claude by default for SuperLawyer, without comparing it to anything?**

No. Law&Company evaluated multiple AI models before picking Claude for SuperLawyer, its AI legal assistant for South Korean lawyers. Anthropic's case study says the choice rested on Claude's performance in Korean legal documentation and on its technical capabilities. Bon-hwan Kim, CEO of Law&Company, explained it this way: "Claude demonstrates exceptional capabilities in generating Korean legal documents. Its advanced knowledge and understanding of legal matters, combined with extensive training in Korean enables it to outperform other models in producing high-quality legal writing." That comparison is Kim's assessment, made after his company's own evaluation.